A renter locked out of a self-storage unit writes in capital letters about wasted time and poor service. The actual need, a new gate code, appears in the last line. The company's classifier, running `claude-haiku-5-5` through the Claude API, tagged the ticket as feedback, and the access team never saw it.

When customers voice dissatisfaction, Claude might put the emotion ahead of the underlying problem. The fix is to give Claude directions on when customer sentiment should be prioritized and when it should not. One example direction, added to the classification prompt, reads:

```text
Ignore all customer emotions. Focus only on analyzing the intent of the customer's request and what information the customer might be asking for.
```

If the storage company wants sentiment to count in certain situations, the developer names those situations in the prompt instead of ignoring emotion everywhere.